A pet-adoption site writes short animal bios with the Claude API from a Go service. A new code path compiles and runs without an error, yet the listings it produces have no bio text. The request literal sets the model and the messages but never gives an output length.

The Anthropic Go SDK does not verify that required body or query fields were filled in. A `MessageNewParams` value with no `MaxTokens` therefore goes out with `0` in that field, and the Claude API can accept `0` and send back no output. Since the client raises nothing, the value has to be written explicitly:

```go
message, err := client.Messages.New(context.TODO(), anthropic.MessageNewParams{
	Model:     anthropic.ModelClaudeOpus5_6,
	MaxTokens: 1024,
	Messages: []anthropic.MessageParam{
		anthropic.NewUserMessage(anthropic.NewTextBlock("Write a bio for a shy beagle.")),
	},
})
```